`option.WithQuery()` places an undocumented parameter in the query string of a Claude API request made with the Anthropic Go SDK. Its counterpart, `option.WithJSONSet()`, places one in the JSON body. Both come from the `option` package and return a `RequestOption`, a closure that changes the request configuration. This call uses the body variant with a placeholder path:

```go
message, err := client.Messages.New(context.TODO(), anthropic.MessageNewParams{
	MaxTokens: 1024,
	Messages: []anthropic.MessageParam{
		anthropic.NewUserMessage(anthropic.NewTextBlock("Name three rivers.")),
	},
	Model: anthropic.ModelClaudeOpus5_6,
}, option.WithJSONSet("some.json.path", map[string]string{"my": "object"}))
```